**Quality control in the datapack-builder skill**

The datapack-builder skill, part of the investment-banking plugin in Anthropic's financial-services GitHub repository, guides Claude in building data packs: standardized Excel workbooks of a company's financials, prepared for investment committee review. Its workflow closes with Phase 5, Quality Control and Validation, followed by Phase 6, Final Delivery. Phase 5 is divided into five groups of checks covering data accuracy, format consistency, structure and completeness, professional presentation, and documentation and assumptions.

Accuracy comes first. Claude is told to confirm that each number can be traced to its origin, checking spot samples and citing the documents, URLs or servers involved. Every calculation must be a formula rather than a hardcoded value, and subtotals and totals must be mathematically correct. A year must read 2024, never 2,024, and no cell may show #REF!, #VALUE!, #DIV/0! or #N/A.

The format checks separate money from counts. Financial data carries a $ sign and operational data does not. A percentage appears as 15.0% rather than 0.15, and negative financial figures go in parentheses. Headers are bold and left-aligned, numbers are right-aligned, and years are stored as text.

Structure and completeness concern the workbook as a whole. All required tabs must be present and properly sequenced, the executive summary must fit on one page, the material must move logically from summary to detail, and no data may be missing. The presentation review then looks at appearance: borders kept to a minimum and used only for structure, sub-items indented consistently by 2 spaces, single and double accounting underlines applied properly, and columns neither too narrow nor too wide.